**Decision guide: which skill fits a misbehaving Data Studio report**

The Claude marketplace lists Data Studio Skills - Automations.app as a plugin for building and auditing Google Data Studio (formerly Looker Studio) dashboards. Its stated coverage runs across BigQuery, Google Sheets, GA4 and Search Console, along with blends, filters, calculated fields and secure report sharing. When an existing report has a problem, the symptom points to the skill.

**Are totals duplicated, or are rows missing, in a blend?**
Choose `data-studio-blend-and-join`. A blend combines data from more than one source, and this skill diagnoses those two faults by matching four things across the sources: the grain (the level of detail that one row represents), the keys, the join type, and the filters.

**Is the report stale, slow, or limited by a quota?**
Choose `data-studio-freshness-and-performance`. It works by isolating the possible causes, which the listing gives as source lag, caching, query cost, and chart load.

**Do the date range, dropdown filter or other viewer controls need to act on particular charts and sources?**
Choose `data-studio-controls-date-filters`. The listing describes it as a design skill: it designs date ranges, dropdown filters and viewer controls so that they affect the charts and sources they are intended to affect.

Filters appear under two of these skills. In `data-studio-blend-and-join`, filters are one of the things matched across blended sources during a diagnosis. In `data-studio-controls-date-filters`, dropdown filters are among the controls being designed.